**Whose version wins when two sides change the same memory file?**

The remote one does. Imagine that a file in a memory store is edited through the Console while an agent in a self-hosted Claude Managed Agents (beta) sandbox edits its local copy, both after the last sync. The agent's `edit` call reports success, yet the following sync overwrites the local file with what the store holds. The evidence is a warning in the worker's log, since the agent receives no error, though it can re-read the file and make its change again. This rule is described as resolving conflicts in favor of the store.